**Q: We've had a jump in errors since this morning, and poking around at random isn't getting me anywhere. I believe the Firetiger plugin for Claude Code has a more methodical way to diagnose this. Does it?**

It does. Run this command in Claude Code:

```
/firetiger:investigate
```

It starts a structured diagnosis session, which is meant for tracking a problem down systematically. Error spikes like yours are one of three kinds of problem that the Firetiger listing names for the command. The other two are latency regressions and missing data. Among the plugin's six slash commands, `/firetiger:investigate` serves the incident investigation end of the observability lifecycle.